The `k12-lesson-differentiation` skill, part of Anthropic's k12-teacher-skills repository, has Claude add a footer to the teacher plan when a Social Studies standard was retrieved from the Learning Commons Knowledge Graph (KG). The footer reads: "Standard text retrieved from the Learning Commons KG. Prerequisite and forward standard grounding reflects [state] standards vertical alignment." The bracketed `[state]` is a placeholder for the state whose standards apply. Its second sentence corresponds to the skill's rule that social studies progressions come from vertical alignment knowledge, since the graph's progression tool returns no data for that subject.